Correctly grouped tool results do not always bring parallel calls back. If a Claude API application using `claude-opus-5-6` already returns each turn's results in one user message and still sees independent operations requested one by one, default prompting might be too weak. The fix is firmer system prompt language, including "Prioritize calling tools in parallel whenever possible." and "whenever you perform multiple independent operations, invoke all relevant tools simultaneously rather than sequentially." Both lines come from the stronger prompt wrapped in `<use_parallel_tool_calls>` tags.